**After every push** is the starting value of the **Review runs** setting for a repository added to Claude Code Review from the admin page. **Review runs** decides how many reviews a pull request gets, and this value runs the most: a review on each push, with cost multiplied by the number of pushes. The other two values are **Once after PR creation** and **Manual (@claude review)**.